**Stating a version or a workspace when uploading a file to the Claude API**

A file upload to the Claude API can state a version and can identify a workspace, and both values can be sent as request headers. Neither header is marked as required for `POST /v1/files`, the Upload File endpoint. A version string such as `2026-10-21` goes in the header named `anthropic-version`. A workspace ID string goes in the header named `anthropic-workspace-id`. In curl, the version header alone looks like this:

```bash
-H 'anthropic-version: 2026-10-21'
```